**Side panel for a connector's interactive app**

The side panel in Cowork and Chat keeps a connector's interactive app open next to the conversation. Claude Desktop v6.6395.0 (2026-11-17) added it, and the addition was listed for third-party (3P) deployments. With the panel, the app and the conversation are both on screen, side by side.